Beatrice builds her monthly forecast for a small software consultancy from the deal records in her CRM. She hesitates to let an assistant log outreach there in case it moves deals, changes figures or removes contacts.

The grow-pipeline skill in Anthropic's Small Business plugin puts a gate on Step 4, where `crm-autopilot` logs outreach. The gate has four rules:

- CRM writes must be approved.
- Contact creation is announced before it happens.
- Deal stage and amount are proposed, never written.
- Nothing is ever deleted.

Under these rules Beatrice hears about a new contact before it is created, and no write happens without her yes. A new stage or amount for a deal reaches her only as a proposal, and the skill does not enter it.